Terminated, archived, and deleted sessions on a self-hosted Claude Managed Agents server can have their `/workspace` volume, which stores the session's files, removed at any moment. An operator who wants to inspect those files after an agent misbehaved can't count on pausing the agent to keep them. The pause (`POST /v1/agents/<agent-id>/pause`) stops new work, but volumes of sessions in these three states fall outside its protection.